"It opened next to the chat the first time, I closed it, and now it never comes back there," writes a teacher who uses a lesson-planning tool inside Claude on the web.

The developer who answers support knows the cause. The tool is an MCP App, and its views (rendered instances of the app's UI) set `preferredDisplayMode` to `fullscreen` so that Claude opens them in the side panel without a click. If the user closed the side panel earlier in the same conversation while it showed a view from that connector, later views with `preferredDisplayMode` stay in the conversation.

Either of two actions ends this state. The teacher can open one of the connector's views with the expand button, the icon that Claude shows above an inline view, or she can reload the page. Other conditions, such as a narrow window, can still keep a view in the conversation.